`~~email marketing` denotes the Email marketing category of the marketing plugin in Anthropic's repository anthropics/knowledge-work-plugins. The placeholder stands for whatever email marketing tool the user connects. Klaviyo is the included MCP server, while Mailchimp, Brevo and Customer.io are listed as other options. Mailchimp is also named as an option in two other categories, Marketing automation and Marketing analytics.